An IT administrator receives a ticket from a finance employee: a forecast workbook opens normally in SharePoint, but Claude never lists it, even when searched by exact name. The company is on Claude's Enterprise plan, and the employee connected a work account. One possible cause is a blocked label. On Enterprise plans, an organization may block some Microsoft Purview sensitivity labels in Claude, and a document with a blocked label can be left out of the search results of Claude's Microsoft 365 connector. The connector refuses a file or email that has a blocked label, or one whose label can't be determined, even when the user can open it in Microsoft 365. The administrator therefore compares the workbook's sensitivity label with the labels that the organization blocks in Claude.